A youth football league's fixture generator usually finishes alone, yet one Saturday the agent stops before a tool call and stays there. The developer wants to know what triggers the stop and how to release it.

In Claude Managed Agents, a tool call pauses for approval in two cases: its permission policy is `always_ask`, or the policy is `auto` and no determination was reached. The paused event shows `evaluated_permission == "ask"`.

The Python client resumes the session with a `user.tool_confirmation` event. Its `tool_use_id` is the paused event's `id`, and its `result` is `"allow"` or `"deny"`.

```python
client.beta.sessions.events.send(
    session_id=session.id,
    events=[{
        "type": "user.tool_confirmation",
        "tool_use_id": event.id,
        "result": "deny",
    }],
)
```

When the league secretary is at the screen, her choice can fill `result`. When the generator runs unattended, the answer should be `"deny"`, and a client should never answer `"allow"` to every paused call.